Two requests landed on the desk of a print shop's developer in the same week. Counter staff wanted Claude to look up paper stock and turnaround times on demand. The production manager wanted Claude to queue large banner jobs, but only when the wide-format printer was idle, and with each attempt written to the shop's own job log.

The deciding question is how much control the application needs over each tool call. For the lookups, the tool runner (beta) in Anthropic's SDKs fits: it runs a tool whenever Claude calls it and handles the back-and-forth with the API. The banner feature needs conditional execution and custom logging, so it belongs in a manual tool-use loop, where the developer's code processes each call itself. Human-in-the-loop approval, such as the manager confirming a job, would also call for the manual loop.